**Setting up a fresh .NET console project. Which `using` lines and which call get Claude Opus 5.6 to reply in the shape of my type?**

Three namespaces and the generic `Create<T>()` overload cover it. This is the C# form of JSON outputs, the structured outputs feature that sets the format of Claude's response.

```csharp
using Anthropic;
using Anthropic.Models.Messages;
using Anthropic.Services;

var client = new AnthropicClient();

var response = await client.Messages.Create<Booking>(new MessageCreateParams
{
    Model = Model.ClaudeOpus5_6,
    MaxTokens = 1024,
    Messages = [new UserMessageParam { Content = "Extract: Ana Ruiz booked a room with breakfast." }],
});

public record Booking
{
    public string Guest { get; set; } = "";
    public bool Breakfast { get; set; }
}
```

`Booking` is an ordinary record, and a plain class works equally well. The Claude C# SDK derives a JSON schema from the type, transforms it, and parses each text block of the response back into a `Booking`.